Once someone has a workflow with Claude that is right, the rest of the team may want to repeat it. Anthropic makes this possible by letting the process be saved so that teammates use it in the same manner whether they are in Outlook, Word, Excel, or PowerPoint. A process saved in this way is called a skill, and the feature is part of Claude for Microsoft 365.